An inspection technician is confirming export files during setup and grows impatient. The column headers make each file's contents look obvious, so he asks why he must approve every one.

The `onboarding` skill of the Claude for Manufacturing plugin requires it. In group 3 of the interview, Claude is to infer what each file in the export folder is from its headers, then have the user confirm each one, one at a time. It is told never to accept the inference alone. The skill gives its reason in one sentence: "A file identified wrong is worse than a file not identified, because it will be joined." The plugin builds one dataset joined out of the plant's systems and exports, so a mislabelled file would become part of it. The technician's confirmation is the check that comes before that join.